CLAUDE.md is an instruction file for Claude Code. According to Anthropic's June 18, 2026 article "Steering Claude Code: when to use CLAUDE.md, skills, hooks, and subagents," it is meant for "facts Claude should hold all the time." The article gives three examples: build commands, monorepo layout, and team conventions. A root CLAUDE.md loads at session start and remains in context throughout, so each line costs tokens whether or not it is relevant to the current work.